**Does the Zoom plugin for Claude have anything for debugging Flutter apps?**

Yes. The partner-built Zoom plugin in Anthropic's knowledge-work-plugins GitHub repository has a Video SDK skill, and that skill contains a Flutter troubleshooting guide titled "Common Issues." It lives at `partner-built/zoom-plugin/skills/video-sdk/flutter/troubleshooting/common-issues.md`.

The guide is organized around seven problem areas: session joins that fail or stall, SDK initialization failures, event callbacks that are not handled consistently, media controls that appear inconsistent, platform-specific issues on iOS and Android, the Android compile error `ZoomVideoSDKDelegate not found`, and ADB connection issues with a physical device. Each area comes with a short list of checks or a fix.